The term message thread refers to a beta feature of the Claude Messages API: you add a `thread` parameter and the header `message-threads-2026-08-12`, and the server keeps the conversation for a short time so that later requests carry only new messages. It should not be confused with a session thread. That name belongs to Claude Managed Agents and denotes a different feature.